Kenji, the IT generalist at a catering company, keeps an inventory of everything staff connect to their AI assistant. The bookkeeper wants to add a billing plugin, and Kenji needs to write down exactly which tools it brings.

The plugin is the Zoho Invoice MCP connector in the Claude marketplace, which according to its listing enables AI assistants to manage invoicing and payment data using natural language. The listing shows four tools:

```
ZohoMCP_executeTool
ZohoMCP_getFeatures
ZohoMCP_getSchema
ZohoMCP_listTools
```

All four names share the prefix `ZohoMCP_`. None is named after a record type, although the listing says the connector can create, retrieve, update and manage invoices, customers, estimates, expenses and payments. Kenji's inventory entry for Zoho Invoice therefore has four lines: `ZohoMCP_executeTool`, `ZohoMCP_getFeatures`, `ZohoMCP_getSchema` and `ZohoMCP_listTools`.